Every time a new client signs, Tomás, an event planner, needs the same setup done, and he does not want to think about which app gets touched first. He only wants to state the result.

This is the problem-first approach in Anthropic's "The Complete Guide to Building Skills for Claude." A problem-first skill starts from a need, and the guide's example is "I need to set up a project workspace." The skill, a set of instructions in a SKILL.md file, orchestrates the right MCP calls in the right sequence, where an MCP call is Claude's use of a tool from a connected service.

The guide states the division of labor this way: "Users describe outcomes; the skill handles the tools." Whoever writes the skill for Tomás therefore puts the choice and order of calls into the instructions, leaving him to say what he wants done.